Enterprise Frontier Safeguards (EFS) is requested through a form in Anthropic's announcement of it, and eligible customers use that form to get started. In the Claude changelog entry dated September 1, 2026, EFS appears under the Security department, and the account types listed for it are Enterprise and API.